**Q: I remember that after `claude -p --resume`, `ExitWorktree` always said there was no active worktree session. So it's useless in resumed sessions?**

That was the behavior before Claude Code v2.1.212. In those versions a non-interactive resume stayed in the starting directory, and `ExitWorktree` reported that there was no active worktree session to exit.

Now, when you resume a session that ended isolated in its worktree and that you didn't exit, Claude Code returns it to the worktree, including with `-p`. Once back inside, Claude can leave with the `ExitWorktree` tool, provided the session has that tool. One reason it may be missing is the `permissions.blockWritesOutsideWorkingDirectories` setting: when that key is on, Claude Code removes both `EnterWorktree` and `ExitWorktree` or refuses calls to them.